A marina's slip-rental agent, built on `claude-opus-4-8`, has a folder of guidance that includes a form-filling guide and a helper script. The developer dropped both files into the folder and wants to be sure they get used when a lease form arrives.

In an Agent Skill, the files bundled beside the main `SKILL.md` are Level 3 content, and Claude accesses them only when they are referenced. The fix is a pointer in the instructions:

```markdown
For advanced form filling, see [FORMS.md](FORMS.md).
```

Once the Skill is triggered and `SKILL.md` has been read, Claude can follow that line and open `FORMS.md` with an additional bash command. Scripts work through a mention as well: when the instructions name an executable such as `fill_form.py`, Claude runs it through bash and receives only its output. With the Messages API, the Skill is listed in `container.skills` and needs the code execution tool.